**Running Claude Code on Agent Platform from GitLab without service account keys**

You do not have to download or store a service account key for a GitLab pipeline to run Claude Code on Google Cloud's Agent Platform. The job can authenticate with GitLab's OIDC token and impersonate a service account instead, through Workload Identity Federation. When setting it up, give the service account only the privileges it needs and write repository-specific trust conditions. The GitLab CI/CD integration for Claude Code is in beta and maintained by GitLab.